**If a Cowork session worked with non-text files, I figured the Compliance API transcript would hand me the originals. Wrong?**

Wrong, yes. Compliance API session transcripts (Claude Enterprise organizations only) expose file contents in one place, the tool calls recorded in the transcript, and only as text. What happens to other content depends on where the session ran. In a local session, on the user's machine, non-text content appears as a placeholder. In a remote session, in the cloud, it is omitted.

OpenTelemetry logging for Cowork and Claude Code handles files differently. It records file paths, and Claude Code can also capture file contents if you turn on an optional, size-capped setting.